Amazon Bedrock supports Resumable Messages as a Messages API beta. With this feature, a long response can pause, return a resumption token, and be finished by a later request. Ten models are listed for it on Amazon Bedrock: Claude Fable 5.1, Claude Mythos 5.1, Claude Fable 5, Claude Mythos 5, Claude Opus 5.5, Claude Opus 5, Claude Opus 4.8, Claude Sonnet 5.5, Claude Sonnet 5 and Claude Haiku 5.5. AWS GovCloud is excluded. The separate Amazon Bedrock (bedrock-runtime) offering has its own model list.